A graduate student studying U.S. trademark activity needs totals, such as how many applications arrived in a given year. Her adviser, a practicing attorney, is more interested in gathering supporting evidence about particular marks. They check whether the GleanMark plugin for Claude has tools for each purpose.

It lists both kinds. Two GleanMark tools do counting:

```
count_filings_by_period
count_trademarks_by_attributes
```

Three have evidence in their names, covering coexistence, crowded fields and disclaimers:

```
get_coexistence_evidence
get_crowded_field_evidence
get_disclaimer_evidence
```

The student can ask Claude how many applications were filed in a year, one of the example questions in GleanMark's marketplace listing. The plugin works from live access to the U.S. trademark record, which the listing puts at over 14 million USPTO filings. All five tools only read, since none is among the four GleanMark research tools that save analysis to the user's account.